The lead programmer at a game studio is chasing a launch-night crash and is about to exhaust her monthly Claude allowance. The studio's tools developer wants a one-command way to give just her a bigger number.

For Claude Enterprise organizations, the Spend Limits API writes a per-user override: a cap set on one member in place of the one they inherit. The Python SDK exposes it in the beta namespace, and the Enterprise Admin API key needs `write:spend_limits`:

```python
client = anthropic.Anthropic()

spend_limit = client.beta.organization.spend_limits.set(
    scope={"type": "user", "user_id": "user_01AbCdEfGh"},
    amount="500000",
    period="monthly",
)

print(f"id: {spend_limit.id}")
print(f"amount: {spend_limit.amount}")
```

`scope` names the member and `period` makes the cap monthly. `amount` is a decimal string in minor units such as cents, so `"500000"` is $5,000 when the unit is US cents. The returned object carries the override's `id` and `amount`.